Tomás works at an agency whose repositories still use yarn classic. After bumping the Claude Agent SDK for TypeScript, his agent runs normally, yet some types no longer resolve fully in the editor. A colleague on pnpm sees no problem.

The cause is version 0.3.143, which moved `@anthropic-ai/sdk` and `@modelcontextprotocol/sdk` from `dependencies` to `peerDependencies`. Runtime is unaffected because both packages are bundled, which explains why the agent still works. npm, bun and pnpm install these peer dependencies automatically, so users of those package managers have nothing to do.

Yarn classic is the exception: its users should add both packages explicitly to get full TypeScript type resolution.

```
yarn add @anthropic-ai/sdk @modelcontextprotocol/sdk
```